The Brevo plugin for Claude provides four template tools. Its Claude marketplace listing says Claude can generate HTML email templates, which are saved directly to the user's Brevo account for the user to review before sending. Among the plugin's 21 listed tools, those with the templates prefix are:

```
templates_get_smtp_templates
templates_get_smtp_template
templates_create_smtp_template
templates_send_test_template
```